**Changing the available tools without invalidating thinking**

An agent built on Claude Opus 5.6, a model with preserved thinking, may pick up new tools when an MCP server connects partway through a conversation, or its code may drop or reword a tool. Writing those changes into `tools` makes the existing thinking blocks invalid under the Claude Platform prefix check. The supported route leaves that parameter as first built and makes additions and removals through a `role: "system"` entry in `messages`, known as a system message.